**Vital Care Finder: an overview**

Vital Care Finder is a plugin for Claude, listed in the Claude marketplace at claude.com/marketplace/plugins/vital-care-finder. Its purpose, as the listing puts it, is to "Find and compare US doctors by specialty, medical need, location, and insurance plan." The coverage is the United States, and the search extends to both primary care and specialist care.

The plugin provides two tools, named `find_doctor` and `find_insurance_plan`.

Comparison is a central part of what the plugin offers. Nearby providers can be weighed against one another on seven points:

1. distance
2. ratings
3. areas of clinical focus
4. insurance match
5. relative cost indicators
6. experience
7. location details

Two of these points concern what care may cost the patient. The cost information takes the form of relative indicators, and the insurance match comes with an explicit limit: Vital Care Finder does not guarantee insurance coverage. A provider that appears as a match for a plan still needs to be checked.

The plugin also stops short of scheduling, since it does not book appointments. Its listing directs users to confirm three things, namely availability, network status and benefits, and to confirm them with the provider and the insurer.